`advisor_20260301`, the Claude API's advisor tool (beta), accepts only certain combinations of models. The executor is the request's top-level `model`, and the advisor is the `model` inside the tool definition. The advisor must be at least as capable as the executor, and any invalid pairing is rejected with `400 invalid_request_error`. With `claude-sonnet-5` as executor, for instance, `claude-opus-4-8` is a valid advisor, while `claude-opus-4-6` is not.

```json
{
  "model": "claude-sonnet-5",
  "tools": [
    {"type": "advisor_20260301", "name": "advisor", "model": "claude-opus-4-8"}
  ]
}
```